**I'm new to Claude Managed Agents and gave my agent a custom tool. Do I have to write the Go code that spots each call, runs my function and sends the output back?**

The Go SDK can do that for you through its session tool runner, created with the beta method `client.Beta.Sessions.Events.NewToolRunner`. You pass it the session ID and your tools. It takes over three jobs: running the custom tool calls that are allowed, sending their results to the session, and reconnecting. Without it, you would send each result yourself as an `OfUserCustomToolResult` event. The runner covers tool execution only: sending confirmations and showing the agent's messages remain with an event loop that you write and run alongside it.